Turning a workload's JWT into a short-lived `org:admin` bearer token for the Claude Admin API is your job only when you call the API with curl. In that case you run the standard Workload Identity Federation token exchange and put the result in the `authorization: Bearer` header. Otherwise the client handles it: the exchange happens at the first request and is repeated, with the identity token reread, before the access token expires. That behavior comes with both the Anthropic SDK and the `ant` CLI.